**Glossary: identifiers and codes you meet when unlinking**

These terms come from Linked billing in Claude Platform OAuth, a beta service whose endpoints, parameters and behavior can change.

**`connection_id`** (`ocon_…`). Identifies one connection, the record tying a customer's Claude organization to a user profile. Sent to `https://auth.claude.com/v1/oauth/revoke`, it ends that connection alone. It is the value to use when you have it, and repeating such a request is safe.

**`user_profile_id`** (`uprof_…`). Identifies the customer's profile in your organization. A revocation that carries it in place of `connection_id` ends every connection that your app has on the profile, including one made after you saved your IDs.

**Unlink** (Console action). Its reach depends on the page. Under **Linked customers** on an app's **Overview** tab, it affects that app only. On the User profiles page, it ends the profile's connections to all of your apps, and test apps count. After an unlink by any route, new customer-billed requests stay stopped until you exchange the code of a new approval.

**`revoked_connection_ids`.** The revocation response's list of the connections that the request ended. An empty list means that there was none to end, usually because the connection was already over or the ID was unknown. To confirm an unlink, check whether the customer is linked.

**`403 user_profile_billing_not_authorized`.** The error that a request billing the customer gets once they are unlinked.

**`401 authentication_error`.** The error that can appear instead when the request was sent with the customer's access token. The connection's OAuth tokens stop working after the unlink, and you can delete them from your secret store.